**Questions to ask before adding Bitsight to Claude**

The Bitsight MCP server is the connector behind the Bitsight plugin in the Claude marketplace. It gives Claude a link to an organization's Bitsight data and API. These questions cover product fit, access and data handling.

**Which Bitsight offerings does it work with?**
There are four: Vendor Risk Management (VRM), Security Posture Management (SPM), Bitsight Threat Intelligence (CTI) and Continuous Monitoring (CM).

**Will it show a user more than that user can already see in Bitsight?**
Bitsight's listing says no. The server uses the person's own identity and respects their role-based access controls, their access groups and their subscriptions. On that basis, the listing states that data outside the user's existing entitlements is never reached.

**Does Bitsight keep what the API returns?**
By the listing's account, Bitsight does not store API responses.

**Is the traffic used for model training?**
The same listing states that Bitsight does not use MCP traffic to train AI models. This is a statement about Bitsight's own practice.

**Can it help with questions about the product itself?**
Yes. Searching the Bitsight Knowledge Base is one of the server's key capabilities. A user who needs product guidance can have the search done inside the Claude conversation, with no need to leave it.